**What `results_url` provides**

`results_url` points to the downloadable results of a Message Batch in the Claude Message Batches API. It is `null` on a newly created batch that is still `in_progress`. The Console offers the results for download as well, provided your organization's permissions allow it. Result sets can be large, so streaming them back is the recommended approach instead of fetching everything in one download.